# Design note: two different "Always allow" answers in Claude Code Projects

Claude Code Projects (public beta) shows an **Always allow** choice in two cross-project situations. The label is the same, but the reach and the way to undo it differ.

## Messaging another project

You might write "Tell my Payments API project that the v2 endpoint is live". The first time, Claude shows the message and asks before sending. **Always allow** sends it and lets those two projects message each other from then on.

To stop this, open **Project settings > General** at claude.ai/code or in the desktop app and turn off **Let this project and other projects message each other**. Doing so also clears that project's **Always allow** choices for messages. Messaging is available on Pro, Max, and Ultra plans; on Team and Enterprise plans an Owner must first turn on **Messages between projects**.

## Reading another project

A request such as "Check my Payments API project for how it handles retries" names a project to read, and Claude asks for access. Here **Always allow** turns on **Let Claude access this project from elsewhere** for the named project. The effect covers more than a pair: Claude in all your other projects can access Payments API until you turn the setting off. This access is available on Pro, Max, and Ultra plans.

The prompt isn't the only route to that access. If you allow access to a project in Claude Duet, Claude in your other projects can access it as well, unless you turned that project's setting off.

| | Messages | Access |
| :- | :- | :- |
| **Always allow** covers | The two projects | All your other projects |
| Setting to turn off | **Let this project and other projects message each other** | **Let Claude access this project from elsewhere** |